**I already wrote new instructions after we switched configurations. Will Claude Desktop's automatic copy overwrite them with my old ones? I'm also wondering about memory.**

Your new instructions are safe. When Claude Desktop on third-party (3P) automatically copies data from an earlier third-party configuration on the same computer, it keeps any instructions that you already set under the new configuration.

The copy brings your global instructions from the earlier configuration, and it brings your memory as well. Memory has one exception: if you paused it, it isn't copied. New tasks use the copied memory and global instructions right away, so there's no acceptance step to go through first.